`quote-build`, the quoting skill in Anthropic's Claude for Manufacturing plugin, decides which lines of an RFQ to quote by reading structured fields, so recommendations cannot be left only in written prose. Three things carry them: a `line_recommendation` on each line, a rolled-up inquiry value of `bid`, `no_bid` or `partial`, and entries in `would_change_recommendation` that each identify the line they would move. Filling in these fields is the job of the customer-inquiry-intake skill.